Selecting text the vim way became possible in Claude Code with release 2.1.118, which brought selection, operators, and visual feedback. There are two modes for it, each with its own key. Pressing `V` starts visual-line mode, and pressing `v` starts visual mode. The keys differ only in case.